**Briefing for agency administrators and security staff: Claude for Government Desktop**

*What changed.* Claude Code and Claude Cowork became available to public sector teams in Claude for Government Desktop, according to an Anthropic announcement dated July 7, 2026.

*Release stage.* Anthropic described both products as being in public beta on that date.

*Application and environment.* The underlying application is the one that Anthropic's commercial customers use. For government teams, Anthropic delivers it through an environment that holds FedRAMP High authorization. FedRAMP is the US government program that authorizes cloud services.

*Controls for administrators.* Anthropic lists three capabilities for this role:

- Administrators can set defaults.
- They can allocate spending across departments and control that spending.
- They can track usage in two ways, per user and per model.

*Material for security teams.* Claude for Government Desktop supplies two things to security staff. One is a set of audit logs that are tamper-evident, meaning that they are designed so that alteration can be detected. The other is documentation to support the agency's ATO process, where ATO stands for authorization to operate. Anthropic describes this documentation as support for a process that belongs to the agency.